Two kinds of scheduled task events never reach the Compliance API's Activity Feed. The first is a user's own action on a task: creating it, editing it or deleting it. The second is a side effect of deleting: the sessions that the task's runs started are deleted too, and the feed records none of those session deletions. A Claude Enterprise integration that reads the Activity Feed therefore learns neither that the task is gone nor that its sessions went with it.